To get a new teammate started quickly, a developer at an esports league is about to send over the secret that his Slack configuration script uses, and to commit it in a config file so that the next person finds it easily.

He should do neither. The secret is an Enterprise Admin API key for the Claude Tag API, the beta API that lets Claude Enterprise organizations manage Claude Tag, Claude's teammate role in Slack. The key is owned by the organization and keeps working after its creator leaves, so a stray copy stays usable. It must not be shared or placed in source control.

His Python script needs no key in its text. This client reads it from `ANTHROPIC_API_KEY`:

```python
import anthropic

client = anthropic.Anthropic()

workspaces = client.beta.organization.claude_tag.slack_workspaces.list()
```